**TypeScript `canUseTool`: return shape for yes and no?**

*Also, does Claude learn anything when I refuse?*

In the TypeScript Claude Agent SDK, the `canUseTool` callback returns a plain object whose `behavior` field carries the decision:

```typescript
// Allow
return { behavior: "allow", updatedInput: input };

// Deny
return { behavior: "deny", message: "User denied this action" };
```

An allow result makes the tool execute with the value in `updatedInput`. Pass the callback's `input` argument through to run the call as Claude requested it, or pass a modified version to change the call. A deny result keeps the tool from executing, and Claude does see the `message`, so use it to explain the reason for the refusal.